After finishing the tutorials, a backend developer named Owen starts copying notebook cells one by one into a service and loses track of which pieces belong together. He would rather read each agent as finished code.

The Claude Cookbook's agent SDK tutorial series (as of September 12, 2025), which uses the `claude_agent_sdk` Python package, provides complete implementations of all three agents. The research agent is in `research_agent/`, the Chief of Staff multi-agent system is in `chief_of_staff_agent/`, and the agent that connects to external systems through MCP (Model Context Protocol) servers is in `observability_agent/`. They are offered as inspiration for integrations into production systems, so Owen can adapt them to his service. The observability module can also be imported directly:

```python
from observability_agent.agent import send_query
```

This helper handles activity display, context reset and result rendering internally.